**Strict tools enabled, Messages API stream timed out midway. Continue or retry?**

Retry from scratch. When a streaming request uses strict tools, an interruption means you discard whatever partial output you received and send the original request again. The same rule covers requests that use structured outputs. These two cases are the exception to Claude's usual recovery method, capture-and-resume, in which you save the content that arrived before the error and send a continuation request so the response picks up at the break. Other streams can use that method, resuming from their most recent text block. A practical way to build this is to have your error handler check first whether the request used structured outputs or strict tools, and route those requests straight to a plain resend.